**Restricted tag keys need an active value**

For a tag key that limits itself to listed values, a project can be tagged only with a value that is currently active on the list. Missing values and archived values are both turned away by the Claude Admin API in the project tags beta. Add the value when it's absent, or ask an owner to restore it when it's archived, and then resend. This `400` response carries `tag_value_not_on_list` in `error.details.error_code`.